To have Claude open your local planning files and save its forecast beside them, gather everything in one place first. Put the driver model, the headcount plan and the previous quarter's assumptions memo together on your computer, and grant access through the Claude desktop app. The extended model, scenario tabs and new memo will be written back to that location, which serves as Claude's working folder for the forecast.